**Q: I'm new to the Claude API and want very long outputs from TypeScript. The SDK refuses my request as too long. What's the preferred fix if I just want one finished message at the end?**

Stream the response. The Anthropic TypeScript SDK throws an `AnthropicError` for non-streaming Messages requests with `max_tokens` above 21,333, and streaming is the recommended way around that check.

Streaming doesn't force you to assemble the pieces yourself. Call `client.messages.stream()`, then call `finalMessage()` on the result to get the complete message:

```typescript
const stream = client.messages.stream({
  max_tokens: 30000,
  messages: [{ role: "user", content: "Hello, Claude" }],
  model: "claude-opus-5-6"
});
const message = await stream.finalMessage();
```

If you would rather read the stream's events in your own code, pass `stream: true` in the request instead.